**Saving database space by trimming Claude's reasoning**

A conversation store might cap long text fields or tidy them before writing. Applied to `thinking` blocks from the Claude API, that housekeeping makes the replay fail, since a replayed block has to match the original byte for byte. A shortened, summarized or re-wrapped version earns a separate 400 reading "cannot be modified". When `prefix_diff.py`, the request-comparison script for preserved thinking, is run on the two requests, it prints `! the thinking text of the block in messages[i] differs`. The name for this error is `thinking_modified`.